A flight-watch bot looks up several airports in one turn and feeds the results back to the model. Before trying Claude with the OpenAI SDK, its developer lists the fields that the loop depends on and asks which ones survive the move.

In Anthropic's OpenAI SDK compatibility layer, which accepts Chat Completions requests for the Claude API, most of the loop carries over. The `parallel_tool_calls` field is fully supported. So are `tool_calls` and `function_call` on `assistant` messages, and `tool_call_id` on `tool` messages. The field that needs attention is `tool_choice`, which is supported with limits. The bot currently names a lookup function there to force a call. On some Claude models, forcing a tool call with a named function or with `"required"` returns a 400 error. On those models the developer should set `tool_choice` to `"auto"`.